**Q: Our agent finishes the hard planning early and then does routine steps. Can we dial effort down mid-conversation without losing the cache? We run Claude Opus 5 on Google Cloud.**

You can, with per-message effort, a beta feature. Insert a `role: "system"` message carrying `output_config.effort` inside `messages`. The new effort level applies to later turns, and the prompt cache is preserved. Requests must include the `mid-conversation-output-config-2026-07-01` beta header.

The beta opened on the Claude API on September 1, 2026 for three models: Claude Fable 5.1, Claude Mythos 5.1, and Claude Opus 5. On September 3, 2026, it became available on Google Cloud for those same three models with the same header, so your setup is covered.